**When to use `/big-bets`**

`/big-bets`, a Claude Code command in public beta on some plans, fits a work or personal project when you're deciding which large job comes next. It can find work that lowers one of your largest bills, collects revenue you haven't billed, or keeps customers from leaving. For a goal that seems out of reach, it shows what Claude could build and how long Claude would take compared with a human team. It can also value and rank an idea, with or without a repository. Organizations with the HIPAA configuration can't use it.